**Fetching allowed sites without prompts while asking about the rest in Claude Code**

An admin may want Claude Code to ask before fetching from the web in general, yet fetch a set of allowed sites with no prompt. Version 2.1.345 (December 10, 2026) supplied this combination: allowed sites are fetched without asking, even with a rule in place that asks about every other site. It is configured in managed settings with `permissions.webFetchAllowRulesSkipAsk`.